**Bringing a retired bucket back after deleting its stack**

Reusing an Amazon S3 bucket whose IAM roles you removed by deleting its stack starts with your Anthropic account team, and that conversation comes ahead of choosing the bucket for any workspace. The requirement applies to customer-owned storage set up with CloudFormation in the Enterprise Frontier Safeguards (EFS) beta. The reason is that a fresh deployment of the CloudFormation template won't give Anthropic its access back.